The Salesforce connector in the Claude marketplace comes with five tools. Their names, as shown on the listing, are `describe`, `discover`, `dispatch`, `dispatch_readonly` and `display_widget`. The listing presents them under its Tools heading, below the description of the Salesforce MCP Server, and gives the names without further explanation of each one.